**I always assumed `audience` was just a label. With `sub` and `email` pinned in my Claude API federation rule for Google Cloud, does it do anything?**

It does a job the other two can't. `sub` and `email` identify the Google service account, while the audience records which consumer the token was issued for. In Workload Identity Federation, setting `audience` in the rule's `match` block makes the rule reject tokens issued for other consumers. Use exactly the value your workload requests from the metadata server. Given this request:

```text
GET http://metadata.google.internal/computeMetadata/v1/instance/service-accounts/default/identity?audience=https://api.anthropic.com&format=full
Metadata-Flavor: Google
```

the rule should contain `"audience": "https://api.anthropic.com"`. To confirm the two agree, decode the identity token and check that its `aud` claim shows the same string.